Anthropic's page on Preserved thinking is a conditional reference in Claude API cost planning with `/claude-api cost-optimize`. The condition is met as soon as one lever in the plan edits conversation history, `system` or `tools`, and from then on the page is required. It governs which history edits are valid. The client-side prune recipes in Anthropic's cost guide and cost cookbook do not account for it.